Priya runs infrastructure at a logistics company. Her Claude Code sessions need to read a few AWS resources, and a colleague suggests reusing a broad operations role that can also restart instances and ship new builds.

That role is the wrong choice for the self-hosted Agent Proxy. When a secrets file entry sets `identity: aws_credentials`, the proxy signs sessions' requests as its own AWS identity. By default, sessions can make any call that identity is permitted on the entry's hosts, including writes.

Priya should grant the identity only what the sessions' calls need. It must not manage VMs, deploy code, or run code in any account that holds the proxy, the proxy's identity, its secrets, a runner, or the orchestrator. The proxy's blocks for dangerous cloud calls are off by default and best effort, so the identity's permissions have to be the real limit.